Raj's support bot gives some wrong answers, and he can't tell whether it found the wrong passages or mishandled the right ones. So far he has judged it by reading a few replies.

The Claude Cookbook RAG (retrieval augmented generation) guide, published July 2, 2024, measures the two stages separately. Its Level 2 Python code creates and loads the summary-indexed database, then runs two of the guide's own evaluation functions over `eval_data`, the set of test questions:

```python
level_two_db = SummaryIndexedVectorDB("anthropic_docs_v2")
level_two_db.load_data("data/anthropic_summary_indexed_docs.json")

avg_precision, avg_recall, avg_mrr, f1, precisions, recalls, mrrs = evaluate_retrieval(
    retrieve_level_two, eval_data, level_two_db
)
e2e_accuracy, e2e_results = evaluate_end_to_end(answer_query_level_two, level_two_db, eval_data)
```

`evaluate_retrieval` reports precision, recall, mean reciprocal rank (MRR) and F1, while `evaluate_end_to_end` reports answer accuracy. The two take their arguments in different orders. Full runs can take a while and may hit rate limits depending on usage tier.